A librarian named Osei is setting up an agent for a very long catalogue page, where the renewal link sits far below the visible area. He would rather not guess how far to scroll. Anthropic's beta Messages API includes a browser tool called `scroll_to`, which scrolls an element into view. Its `target` is an element reference (`BetaBrowserRefTarget`), meaning an identifier returned by an earlier `read_page` or `find` result, so the link has to be located first. The optional `tab_id` selects the tab and defaults to the active tab when omitted.

```json
{ "target": { "type": "ref", "ref": "ref_7" } }
```

The separate `scroll` tool works differently, taking a coordinate target, a direction and a number of wheel notches.